**Reading 79.2% versus 76.0% against run-to-run noise**

Identical runs that pass anywhere from 85 to 93 of 114 tasks cannot resolve a gap of fewer than 4 tasks. This was the situation when Anthropic turned prompt caching on for Claude Sonnet 5 at default effort on tau2-bench retail, and the pass rate moved from 79.2% to 76.0%. Every cached run did score at or below every uncached one, but the gap falls within the spread of the cached configuration, so the sample was too small to measure an accuracy change.